**Is a short page the last page when listing Claude projects?**

*I've written plenty of API clients, and my usual rule is that fewer rows than `limit` means I'm finished. Does that hold for projects and project attachments in the Claude Compliance API?*

It doesn't hold here. List projects and List project attachments, both available to Claude Enterprise organizations, can return a page with fewer entries than `limit` while more results are still waiting. A page can even contain zero entries with `has_more` set to `true`. The row count tells you nothing about completion, so ignore it as a stop signal. Read `has_more` on every response, request the following page with the `next_page` token while it is `true`, and end the loop only once it comes back `false`.